**Who adds Claude Science plugins on each plan**

Two collaborators compare notes on setting up Claude for research. One is an independent consultant on a Max plan, and the other works at a biotech company on a Team plan. They expect to follow the same steps and to install each tool separately.

Claude Science delivers its tools as plugins. A plugin packages skills, connectors, and commands so that they are added to Claude as one unit, which spares both people from adding the pieces one at a time.

The setup differs by plan. On a Pro, Max, or Ultra plan, the user chooses which sets of Claude Science plugins to add, so the consultant makes that choice herself. On Team and Enterprise plans, an Owner turns on Claude Science, so the company researcher needs an Owner of his organization to do that.